The Individual Contributor License Agreement v2.2 for Anthropic's claude-code-playground repository includes a warranty disclaimer in section 6. Unless applicable law requires otherwise or something else is agreed to in writing, the contributor provides Contributions (original works intentionally submitted to Anthropic, PBC) on an "AS IS" basis, without warranties or conditions of any kind, either express or implied. The disclaimer covers, without limitation, warranties or conditions of title, non-infringement, merchantability, or fitness for a particular purpose.